A front-end developer built an internal catalog page that lists each of her team's packaged instruction sets by title and shows a date computed from the revision number. Following an upgrade, the titles are blank and the dates are broken.

Her page reads beta Skills through the Anthropic TypeScript SDK, and version 0.122.0 (2026-08-27) changed those fields. On `BetaSkill`, the Skill object, `display_title` became `display_name`, and the same rename applied to `SkillCreateParams`, so her creation form must change too. The field `latest_version` became `latest_version_id`.

Skill versions got the types `BetaSkillVersion` and `BetaDeletedSkillVersion`, which replaced the `Version*Response` types. A `BetaSkillVersion` is addressed by its `id`, which has the form `skver_…`. The Unix-timestamp `version` field was removed, which explains the broken dates: there is no longer a timestamp in that field to convert.